`azure/login@v2` is the authentication step in the Claude Code Action example workflow for Microsoft Foundry with OIDC (OpenID Connect). It takes three inputs, `client-id`, `tenant-id` and `subscription-id`, filled from the secrets `AZURE_CLIENT_ID`, `AZURE_TENANT_ID` and `AZURE_SUBSCRIPTION_ID`. The step precedes `anthropics/claude-code-action@v1`, which the example runs with `use_foundry: "true"`.

```yaml
- name: Authenticate to Azure
  uses: azure/login@v2
  with:
    client-id: ${{ secrets.AZURE_CLIENT_ID }}
    tenant-id: ${{ secrets.AZURE_TENANT_ID }}
    subscription-id: ${{ secrets.AZURE_SUBSCRIPTION_ID }}
```